If most of the wait goes to Claude writing out a long answer, the order of attack on the Claude API is fewer tokens, then faster tokens. Fewer tokens come from specifying the shape of the output, using structured outputs, and leaving out commentary between tool calls. Be aware that a tight shape may cut needed content and that an agent's later steps change with shorter replies. Faster tokens come from a different model or, at a higher cost, from fast mode.